**`tool_choice: "auto"` as the replacement for forced tool calls**

`"auto"` is the `tool_choice` value to use in Claude's OpenAI SDK compatibility layer when a model rejects forced tool use. Two forms of `tool_choice` force a tool call: the value `"required"` and a named function. Either one returns a 400 error on some Claude models, so a request that works with one model may be refused by another.